**Why existing MCP sampling code can break after an SDK upgrade**

Code written to read a single content block from a Model Context Protocol (MCP) sampling result may stop working on newer SDK releases. SEP-1577 (created 2025-09-30, Final status, preserved as a historical record) anticipated this: the result type became `AssistantMessageContent | AssistantMessageContent[]`, so callers have to check which form arrived and act on it. The wire format is a separate matter and stays backwards compatible, because array responses are prohibited (MUST NOT) for spec versions earlier than Nov 2025. The field covered by that prohibition is `content` in the `CreateMessageResult` returned by `sampling/createMessage`.